`last_activity_date` is an optional field on each row returned by the Claude API's beta List User Activity endpoint, `GET /v1/organizations/analytics/users`. It holds a string in YYYY-MM-DD format, or null, and names the most recent UTC day inside the requested window on which the user had any counted activity. While last-activity reporting is not enabled for the organization, the field does not appear in the response at all. The endpoint serves organizations on a Claude Enterprise plan and needs an API key with the `read:analytics` scope.